The target architecture decides part of what a Zoom Meeting SDK app for Windows has to ship. An x64 build, an x86 build and an ARM64 build each get their own list of runtime DLLs and their own placement instructions. In all three cases the Zoom plugin's deployment guide, part of Anthropic's knowledge-work-plugins repository, says the developer must distribute the appropriate set with the app. The DLLs in question are the Microsoft Visual C++ runtime libraries.